**Before I switch this shell to Claude Platform on AWS, is there a checklist of things to clear so `ant` really uses AWS?**

There is, because several credentials outrank the AWS settings in the `ant` CLI (AWS support needs 1.42.0 or later, newer for `ant apply`). Go through these:

- Unset `ANTHROPIC_API_KEY`, `ANTHROPIC_AUTH_TOKEN` and `ANTHROPIC_PROFILE`.
- Leave `--profile` off your commands.
- Set no Workload Identity Federation variables.
- Don't set `ANTHROPIC_GOOGLE_CLOUD_PROJECT`, `ANTHROPIC_GOOGLE_CLOUD_WORKSPACE_ID` or `ANTHROPIC_GOOGLE_CLOUD_LOCATION`.

Any one of them left in place takes precedence over your AWS region and workspace ID. Afterwards, check that AWS is the active credential:

```sh
unset ANTHROPIC_API_KEY ANTHROPIC_AUTH_TOKEN ANTHROPIC_PROFILE
ant auth status
```